Thin coverage for a key custodian or date range is a reason for Claude to ask the user for more when building a timeline from a production. The material it works from includes raw custodial mailboxes or drive exports if supplied, data pulled by custodian and date range through an available MCP connector (Everlaw, Relativity, DISCO or Aurora), and the production export or Bates set itself, read by Bates range and date. These instructions form Step 1 for `--documents` mode of the `/chronology` skill in the litigation-legal plugin of Anthropic's claude-for-legal GitHub repository.